"The fix turned out to be on our side. What do I need to do before I let go of this?" A support team lead at an online learning company asks this after discovering that a login problem she sent to engineering was something her own team could solve.

Taking an issue back from the team it was raised to is called de-escalating, and the customer-escalation skill in Anthropic's customer-support plugin lists four steps for it:

1. Notify the team you escalated to.
2. Update the ticket with the resolution.
3. Inform the customer of the resolution.
4. Document what was learned for future reference.

In her case, that means telling engineering the issue is stood down, recording the solution in the ticket, letting the customer know the login problem is resolved, and writing down what the episode taught the team.